A gain of 2.7 percentage points came together with an 11.9% lower cost per agentic task when Anthropic let Sonnet 4.6 consult Opus 4.6 for guidance instead of working alone. The two configurations shared high effort and bash and file editing tools but differed elsewhere: Sonnet 4.6 solo had adaptive thinking, and the advised version had thinking turned off plus Anthropic's suggested coding system prompt. Anthropic averaged five trials of 300 problems in nine languages and published the figures on April 9, 2026. They are the SWE-bench Multilingual results for the advisor strategy.